`sms_campaign_number_opt_status` is the resource part of the Zoom Phone OAuth scopes for the opt statuses of phone numbers assigned to an SMS campaign. The granular scopes reference of the Zoom plugin in anthropics/knowledge-work-plugins gives a read form for the endpoint that lists those statuses and an update form for the endpoint that changes them. Each form comes with an `:admin` and a `:master` suffix.

```
phone:read:sms_campaign_number_opt_status:admin
phone:read:sms_campaign_number_opt_status:master
phone:update:sms_campaign_number_opt_status:admin
phone:update:sms_campaign_number_opt_status:master
```